The 2026-10-15 release of the Anthropic CLI, numbered 1.42.0, made one API change, and it concerned speed in Messages. It had two parts, a parameter and a usage field. The parameter that `ant` gained is called `speed`, while the field sits under `usage` and is written `usage.speed`.